The Canopy build plan, `prompts/canopy/BUILD_PLAN.md` in the archived repository anthropics/riv2025-long-horizon-coding-agent-demo, lists three environment prerequisites for building its JIRA-like project management app. Node.js 20+ must be installed for development. Package management uses either pnpm or npm. A modern browser is also required, and the plan names Chrome, Firefox, Safari and Edge as the options.